**`anthropic_access` activity type**

`anthropic_access` is a compliance activity type returned by `GET /v1/compliance/activities`, the activity feed of the Claude API's Compliance API. An activity of this type records that an Anthropic employee accessed customer data under a permitted access reason. Passing the type in the `activity_types[]` query parameter limits the feed to these records.

```
GET /v1/compliance/activities?activity_types[]=anthropic_access
```